**Surely a one-hour cap on proxy sessions is harmless for a Claude Enterprise MCP tunnel, since each tool call is short?**

That reasoning assumes each call gets its own connection, which isn't how the tunnel works. The tunnel client (`tunnel-client`) connects over WebSocket to `elm.relay.anthropic.com` and `maple.relay.anthropic.com`, the connections are long-lived, and all calls share the connection. When the forward proxy closes one, the calls on it end, however recently they started.

Ask your network team to remove the time cap for the tunnel client's connections. Make the same request for size limits, such as a maximum amount of data per connection. This guidance holds for any forward proxy, whether it intercepts TLS or not.